The builder of a sports-statistics assistant wants to try one run with its model requests served from the US. The agent runs `claude-opus-5-6` with no geography set, and she would rather not create a second agent for the trial.

With Claude Managed Agents (beta), she creates the session with an `agent_with_overrides` object, which changes configuration for that session only, and puts `inference_geo` in the `model` override. That field pins the geography serving the session's model requests. The model `id` must be restated even though it is unchanged, because the override replaces `model` in full. In Python:

```python
session = client.beta.sessions.create(
    agent={
        "type": "agent_with_overrides",
        "id": agent.id,
        "model": {"id": "claude-opus-5-6", "inference_geo": "us"},
    },
    environment_id=environment.id,
)
print(f"Inference geo: {session.agent.model.inference_geo}")
```

The response echoes the pin in `session.agent.model.inference_geo`. The value is checked against the workspace's `allowed_inference_geos` when the session is created.